**Keeping a method's own query parameters**

Query parameters that an Anthropic TypeScript SDK method normally sends will go missing once you set the query through a request option, unless you list them there yourself. The value you supply replaces the method's parameters and isn't combined with them. So the object should contain both your extra entry, for example `{ baz: "value" }`, and the original parameters. The option that behaves this way is `query`, passed in the method's last argument. When the thing to add is an HTTP header, the matching option is `headers`.